How do database rows become something Claude can sum and sort? That question came up for a developer of a laundromat chain's usage reports, whose SQL tool hands back JSON as plain text.

In programmatic tool calling, Claude invokes the developer's tools from Python inside a code execution container (tool version `code_execution_20260120` or later). Tools marked `allowed_callers: ["code_execution_20260120"]` are async functions that return a string: the text of the `tool_result`. On a supported model such as `claude-opus-5-6`, Claude's code waits for them with top-level `await` and parses whatever it needs as structured data:

```python
rows = json.loads(await query_database({"sql": "<sql>"}))
```

Here the call is awaited directly, the argument is one dict, and `json.loads` turns the returned text into rows. The laundromat's JSON text can go back unchanged as the tool result.